# Briefing: Branch Maintenance with `/clean_gone`

**What it is.** `/clean_gone` is one of three slash commands in the Commit Commands Plugin, alongside `/commit` and `/commit-push-pr`. The plugin is for Claude Code and is stored under `plugins/commit-commands` in Anthropic's `claude-plugins-official` GitHub repository. Each of its commands replaces a run of manual git commands, so that developers switch context less often.

**The job it does.** The command cleans up local branches that have been deleted from the remote repository. These are the branches marked with the status [gone].

**Order of operations.** Claude lists all local branches to identify the [gone] ones. It next finds and removes any worktrees associated with those branches, and only afterwards deletes the branches. Regular branches and worktree branches are both handled. At the end, Claude reports what was removed, or says that no cleanup was needed.

**When to run it.** The plugin's README recommends periodic use. It names particular occasions: after several pull requests (PRs) have been merged and their remote branches deleted, and when the local branch list is cluttered with stale branches.

**Safety.** The README describes the command as safe to run, giving the reason that it "only removes branches already deleted remotely".

**Place in the workflow.** In the README's feature branch workflow, `/commit` is run repeatedly during development and `/commit-push-pr` is run when the PR is ready. `/clean_gone` makes up a separate maintenance workflow:

```bash
# After several PRs are merged
/clean_gone
# Clean workspace ready for next feature
```